**`telemetry.forward_to` in the Claude apps gateway**

The `telemetry.forward_to` key in `gateway.yaml` lists the collectors that the Claude apps gateway relays Claude Code telemetry to. Each entry takes a `url`, optional `headers`, and optional switches for the `metrics`, `logs`, and `traces` signals. The gateway appends the signal path itself, so the URL leaves off a suffix such as `/v1/metrics`.

```yaml
telemetry:
  forward_to:
    - url: https://otel-collector.internal.example.com
      headers:
        Authorization: ${OTLP_TOKEN}
      metrics: true
      logs: false
      traces: false
```

`${OTLP_TOKEN}` is an environment variable reference that the gateway resolves at boot.